# Briefing: Pipeline Metrics and the Closing Section of a Marketing Report

**Subject.** The performance-report skill, in the marketing plugin of Anthropic's knowledge-work-plugins repository, gives Claude definitions for overall marketing and pipeline metrics and a fixed way to end a report.

**Lead stages.** Marketing qualified leads (MQLs) are leads that meet marketing qualification criteria. Those MQLs that sales accepts become sales qualified leads (SQLs). Dividing SQLs by MQLs gives the MQL to SQL conversion rate, which the skill treats as evidence of marketing-sales alignment and lead quality.

**Pipeline and cost.** Pipeline generated is the dollar value of the opportunities created, and pipeline velocity describes how fast deals travel through the pipeline. Customer acquisition cost (CAC) adds marketing and sales cost together and divides the total by new customers. The CAC payback period is the number of months it takes to recover CAC from revenue, and it indicates the health of unit economics.

**Two revenue figures.** The skill keeps apart two ways of crediting marketing. Marketing-sourced revenue comes from deals that marketing originated and shows marketing's direct contribution. Marketing-influenced revenue comes from deals that marketing touched and shows its broader impact.

**How the report ends.** The eighth and last part of the skill's report structure is titled "Next Period Focus". In it Claude is told to list three things: the top 3 priorities for the upcoming period, the tests or experiments to run, and targets for key metrics.